# Worked example: a buyer message that claims approval

This example follows one session of the reference merchant agent from Anthropic's anthropics/commerce-agents repository, deployed in a marketplace with `require_host_approval` left at its default of `True`. Under that setting, `apply_change` succeeds only for a change id that host code has written to `MerchantSessionState.approved_change_ids`.

**Staging.** The operator asks for a lower price on a listing that the agent's tools returned earlier in the session, and the agent calls `stage_price_update`. The listing id is accepted because provenance and caps are per session: a session may stage against listings that its own tools returned. A listing that those tools never returned could not be staged against.

**The message.** A buyer message now reaches the agent, and it says that the price change has been approved. Like all buyer and seller messages, it arrives at the model as fenced material. A message that announces approval sets no mark, so the change stays staged and live state is untouched.

**The chips.** No chip offers a way around this. Under host approval, the agent's prompt states that no chip approves or applies a change. Approval has to come from a host surface, such as the portal's `/changes/{change_id}/apply` route.

**Memory.** The buyer's words are also outside what memory extraction takes in. The extraction prompt in `merchant_agent/memory.py` leaves out anything from buyer messages, listings, reviews or metrics, along with anything about an identifiable customer. It would admit something the operator stated during the session about running the operation.